**Q: How has the way people use Agent Skills been changing as more teams adopt them?**

In "Building agents with Agent Skills," Anthropic picked out three trends as adoption grew: skills were getting more complex, they were working alongside MCP (the standard for connecting agents to external tools and data), and non-developers were building them.

On complexity, Anthropic noted that early skills were simple documentation references. Later ones had become sophisticated multi-step workflows that coordinate data retrieval, complex calculations and formatted output across multiple tools. Anthropic said these three trends shape how it thinks about skill design and about the tooling it is building to support skill developers.